WIF, short for Workload Identity Federation, lets an Azure workload authenticate to the Claude API with an identity from Microsoft Entra ID. Entra issues the workload a JSON Web Token (JWT). The workload sends that JWT to Anthropic's `POST /v1/oauth/token` endpoint and gets back a short-lived Anthropic access token whose value starts with `sk-ant-oat01-`. Calls to Claude are then authenticated with the Anthropic access token.